A backend developer at a logistics company ships an application that runs against a cloud database, and she wants her coding agent to work with the same engine on her laptop. She is looking for something that teaches the agent how to handle that local copy.

The Claude plugin marketplace lists a plugin for this, called Azure SQL Developer and made by Microsoft. It supplies agent skills for the product of the same name. That product, Azure SQL Developer, is the Azure SQL Database engine running locally in a container, so the name refers to two things: the local engine and the plugin that teaches an agent to use it.

She can find the listing at https://claude.com/marketplace/plugins/azure-sql-developer, which names Microsoft as the maker and includes a link to view the plugin's source.